A backend developer named Tomasz built an MCP server that runs slow report jobs, and while implementing their lifecycle he hit wording he found ambiguous. He wants to know who is driving the effort and whether it has a deadline.

His question belongs to the MCP Tasks and Events Working Group, under the work item called "Tasks stabilization and core protocol promotion." Tasks is MCP's foundation for durable asynchronous execution, published as the `io.modelcontextprotocol/tasks` extension. That item is marked In Progress, and its champion is Luca Chang, whose GitHub handle is @LucaButBoring. No target date is listed for it, so Tomasz has no published date to plan a release around. Collecting implementation feedback and resolving ambiguities are within the group's scope, which makes his notes relevant input. The extension lives in the modelcontextprotocol/ext-tasks repository.